**Moving Claude Code's temporary directory to a volume with room**

Sometimes you would rather not clear files from the volume where Claude Code keeps command output, even though it has run out of space, inodes, or quota. You can relocate instead. Pick a directory on another volume that has room, restart Claude Code so that it uses that directory, and then ask Claude to repeat the failed command. The directory is supplied through the environment variable `CLAUDE_CODE_TMPDIR`.